**JPEG output in the Claude Cookbook zoom tool**

The Claude Cookbook zoom tool returns its magnified crops as JPEG rather than PNG. Tool results accumulate in the conversation, and just a few full-budget PNG crops of a detailed chart can exceed the Claude API's 32 MB request size limit. The tool's Python encoder saves JPEG with Pillow at quality 92 and with full chroma resolution, which avoids smearing thin colored chart lines:

```python
image.save(
    buffer, format=format, **({"quality": 92, "subsampling": 0} if format == "JPEG" else {})
)
```